Conference attendees get schedule answers in a chat widget whose Python backend forwards the first content block of each Claude Opus 5.6 reply. After the organizers started attaching the session calendar mid-chat, that first block stopped being the answer.

When an MCP connector server is added mid-conversation through the Claude API (beta, using `inline-tools-2026-09-15` and one `mcp-client` header), the response opens with an `mcp_tool_listing` block for every server whose tool list the API fetched. That makes `content[0]` unsafe to read as text. Branch on each block's `type` instead:

```python
for block in response.content:
    match block.type:
        case "mcp_tool_listing":
            print(block.mcp_server_name, [tool.name for tool in block.tools])
        case "text":
            print(block.text)
```

A listing block reports the server in `block.mcp_server_name` and its tools in `block.tools`. The words meant for the attendee are in `block.text` of the `text` blocks.